# Design note: where two Claude Code MCP policy keys belong

An organization that delivers most of its Claude Code policy through server-managed settings can't assume that every key travels that way. Two MCP-related keys show the difference.

**`managedMcpServers`** provides remote MCP servers to all users (v2.1.259 or later). It has four possible homes: server-managed settings, a Claude apps gateway policy, an MDM profile or registry policy, and `managed-settings.json`. Central delivery works for this key.

**`allowClaudeInChromeWithManagedMcp`** lets Claude in Chrome run next to the servers in `managed-mcp.json`, the exclusive-control file that otherwise blocks it in terminal sessions. Setting it to `true` requires v2.1.282 or later. This key is device-only: Claude Code reads it from an MDM-deployed plist, an HKLM registry key or a system `managed-settings.json`, whichever it selects on that device, even if everything else arrives from the server. The rollout therefore needs a device deployment step. The denylist needs a check too, since a `deniedMcpServers` entry for `claude-in-chrome` overrides the key.

**Validation.** Each `managedMcpServers` entry loads only if it passes every check. A failure is contained: the bad entry is dropped, the remaining ones load, and a notice appears in `/status`. When the key is part of a gateway policy, the Claude apps gateway runs those same checks at boot.

**Keep Claude Desktop separate.** Claude Desktop also has a managed setting called `managedMcpServers`, yet its value is an array with a different entry shape, whereas Claude Code expects an object keyed by server name. Given the array, Claude Code records a notice and doesn't load it. Maintain one definition per product and copy in neither direction.